**Trailing slash on MCP skill folder URIs or not? Also, my folder doesn't show up in `resources/list`. Is it unreachable?**

Leave the slash off. SEP-2640, the MCP Skills Extension (Final, created 2026-04-23), writes directory URIs without a trailing slash, so the templates folder of a `pdf-processing` skill is `skill://pdf-processing/templates`.

Your folder is still reachable. A directory resource, meaning a resource whose `mimeType` is `inode/directory`, does not have to appear in `resources/list`. It is addressable whether the server lists it or not. If the server declares `directoryRead: true` for the `io.modelcontextprotocol/skills` extension, a client can pass the unlisted URI straight to `resources/directory/read` and get the folder's direct children.